# Design review: a plan that mixes up Claude Tag and Claude Managed Agents

**Proposal under review.** "We'll define an agent on the Claude Platform with our MCP servers and system prompt. Claude in our Slack channel will then pick up those tools. Individuals will add their own tools in Slack's settings. We'll set the nightly run in Claude Tag admin settings."

**Comment 1: the agent won't affect Slack.** Claude Managed Agents and Claude Tag, the product behind Claude in Slack, have no settings in common. An agent defined on the Claude Platform doesn't change how Claude behaves in Slack. A Claude Tag channel session uses the connections an admin attached to the channel, so ask an admin to attach what the channel needs.

**Comment 2: Slack is the wrong place for personal tools.** Slack offers no connector settings. People add connectors to their own claude.ai accounts and see them at `claude.ai/customize/connectors/yours`. Those connectors apply in one-to-one DMs, which run on the person's own account. In a channel, Claude can use them for that person's own tasks once the person allows it.

**Comment 3: the nightly run belongs in Managed Agents.** Claude Tag admin settings can't configure a Managed Agent. Use a scheduled deployment, which runs the agent on a cron schedule.

**Comment 4: details are missing.** Managed Agents is a developer product, a pre-built agent harness running in managed infrastructure. It is configured through the Managed Agents API and requires a Claude API key. The plan should specify the agent's model, system prompt, tools, MCP servers, and skills, and choose an environment: a cloud sandbox or a self-hosted sandbox on our own infrastructure.